**Letter to a new teammate inheriting our eval**

Welcome. You are taking over the eval for our Claude API agent, and you will hear that it is in good shape: the cases, harness, metrics and grader have all been checked. Please believe that, and also know that it is not enough. An eval can be right in each of those respects and still lack the resolution to see the effect a decision depends on.

We test for this at two moments. One is ahead of the first full pass. The other is ahead of round 1 of a hillclimb, the loop where we change something, re-score and repeat. Learning about the gap after several paid rounds is the expensive route.

We ask four questions:

1. Is the noise floor (the margin of chance in a score difference) small enough for the decision?
2. Do the train and test sets come from one population?
3. Is the mechanism behind the score really wired in?
4. Does the headline number recompute from the raw rows?

You can try the last two yourself on day one. For the third, pick whatever the score is meant to depend on, whether a tool, a memory store or an instruction file. Run the eval without it and confirm the score falls. Run it again with the mechanism on and read the transcripts to confirm it engages. When the score hardly differs, the eval is not measuring the lever you intend to pull.

For the fourth, ignore the aggregate field in the results and rebuild the figure from the per-case `grade` values. A sum reported as a mean, or a per-rep figure confused with a per-case one, can look exactly like a breakthrough. The number you report should be one you calculated yourself.